**Case study: is a tool slow, or is it failing? (Claude Managed Agents Console session viewer)**

Priya maintains an agent on Claude Managed Agents, and users say its latest runs feel sluggish. She has the Developer role, one of the two roles (with Admin) that can open the session viewer at Managed Agents -> Sessions in the Console sidebar.

She starts at the session list. Each row gives a session's ID, name, status, agent, tokens in and out, and cost. A user sent her a session ID, so she searches by ID. Without one she could have narrowed the list with the status or created filters.

Inside the session she presses `d`, which toggles the Inspector side panel. Its five tabs are Session, Events, Tools, Resources and Threads. The Tools tab reports call counts, failures and median duration for every configured tool. One tool has a short median duration but many failures, so she jumps from the tab to one of its calls.

The transcript supplies the context. It is grouped by model request, and it shows thinking, streaming text and each tool call's inputs and results. She types the tool's name into the Filter events box, which also matches event ID, type or text, and presses Enter to move from match to match. The failed calls share one malformed input.

With the filter still active she downloads JSON, and the export contains only the filtered events. Last, she opens the Session tab, which holds details, metadata and a chart of cumulative cost versus the budget, to see how close the run came to its budget.